Before a planning meeting, the lead of a farm-equipment troubleshooting app has to answer one question. Her company sells the app to dealers on different clouds, and she wants the agent's reply to appear word by word in every deployment.

The feature for this is event deltas in Claude Managed Agents, which previews an agent's response text while the model is still generating it. It is in beta under the beta header `managed-agents-2026-04-01` on four platforms:

- Claude API
- Amazon Bedrock
- Claude Platform on AWS
- Claude Models on Google Cloud (Anthropic managed)

The status is beta on all four, which belongs in her plan. To turn previews on, each stream connection adds the `event_deltas[]` query parameter, for example with the value `agent.message`. The buffered `agent.message` event remains the authoritative record of the reply.